A marketing automation product has tools named `post2`, `fetch_data` and `do_update`. Users ask to "message the launch channel," and the right tool is often missing from what Claude's catalog lookup returns.

The product uses the Claude API's tool search tool, which searches tool names, descriptions, argument names and argument descriptions, then loads the matches. Vague wording in those fields leaves a search little to match, so the remedy is in the definitions.

Names and descriptions should be clear and descriptive, with keywords that match how users describe tasks, such as "message" and "channel." Names should also share a consistent prefix by service or resource, for example `slack_` or `github_`, so one search matches the whole group. Here `post2` could become `slack_post_message`. After the rewrite, the developer monitors which tools Claude discovers and refines the descriptions of any that are still missed.